A product marketer is switching laptops and wants her conversation history, the documents she shared, and what Claude remembers about her work to come along. Some weeks ago she paused that remembering and forgot about it.

The export in Claude Desktop on third-party (3P) fits her need once an administrator has turned on export and import. She saves her data to a zip file on the old device and imports it on the new one. With Claude Desktop 4.23118.0 or later, the same operating system, and the same organization on both devices, the export moves chats and tasks, their attached files and output files, and some app preferences such as keep-awake settings and prompt suggestions. It also moves memory, including project memory.

Her pause matters here: if memory was paused on the old device, it is in the export file but isn't imported.